For a lab that wants each member to apply one set of analysis steps to their own data in Claude Science, the answer is to save that pipeline as a skill. If the lab needs to hand out several such skills along with the connectors they rely on, a plugin is the form that packages them. Neither can be shared without a Team or Enterprise plan.